# Decision Guide: Matching a Goal to an Anthropic Course

Anthropic keeps its educational courses in the anthropics/courses repository on GitHub. The cases below match four common goals to the course that addresses each one.

**You have not yet worked with the Claude SDK.** Start with Anthropic API fundamentals, the first course. It covers the SDK essentials, among them how to get an API key, how to work with model parameters, how to write multimodal prompts and how to stream responses.

**You know prompting techniques but need to apply them to harder prompts.** Real world prompting, listed third, teaches how to incorporate those techniques into complex, real-world prompts. A student who works with Google Vertex can use the Google Vertex version of the course, which is on the repository's `vertex` branch.

**You have prompts and want to know how good they are.** The fourth course, Prompt evaluations, fits this goal. In the README's words, students "learn how to write production prompt evaluations to measure the quality of your prompts."

**You want to add tool use to a workflow with Claude.** Tool use is the fifth and last course. Anthropic says that it "teaches everything you need to know to implement tool use successfully in your workflows with Claude."

A student with several of these goals can take the courses by their numbers, since the numbering is the order in which Anthropic suggests completing them.